Automatic summarization at a token threshold is not switched on for Claude Messages API requests until the developer asks for it. After opting in, the default starting point is 150,000 input tokens. Opting in means listing one strategy under `edits` in `context_management` and sending the `compact-2026-01-12` beta header, as in this Python call:

```python
response = client.beta.messages.create(
    betas=["compact-2026-01-12"],
    model="claude-opus-5-6",
    max_tokens=16000,
    messages=messages,
    context_management={"edits": [{"type": "compact_20260112"}]},
)
```

The feature is threshold compaction (beta), and the strategy that enables it is named `compact_20260112`.